# Environments in the Claude Desktop Code tab

Claude Code appears in the Claude Desktop app as the **Code** tab. Each conversation there is a session, and each session runs in an environment that you pick before sending the first message. That choice settles two things: where Claude executes its work and how you connect to it. Four kinds exist: Local, Cloud, SSH, and, on Windows only, WSL.

Local and Cloud show the contrast most clearly. A Local session runs on the computer in front of you and works directly with the files stored there. A Cloud session runs on infrastructure that Anthropic manages by default, and it carries on working after you close the app.

## Saved environments

To reuse a choice in later sessions, Desktop lets you keep it as a saved environment. This is an entry in the environment selector, the control beside the prompt box for choosing where Claude runs. The entry records that location so future sessions can start there. For local and SSH entries, it also stores the folders Claude works in.

Saved local and SSH environments belong to the current layout of the Code tab. Someone who cannot find them should check which layout they have and how to get the current one.

The selector may already hold local or SSH entries that you never made. When you first open the Code tab in the current layout, Desktop builds as many as eight saved environments on its own, drawing them from the local and SSH folders you used most during the last month. They can be edited or deleted like any entry you created yourself.